**Onboarding conversation: a new engineer meets the text watermark**

Priya had just joined a team whose app calls Claude Opus 4.5 through a third-party client library. She asked Tom, the lead, about a ticket that said the app's output should carry Anthropic's text watermark, the mark on text that supported Claude models generate.

"What do I have to build?" she asked.

"Usually nothing," Tom said. "Requests stay the same, and so does the code that handles responses. The exception is a team like ours, if it relies on the watermark and sets `temperature`, `top_p`, or `top_k`."

"The sampling parameters. Do they switch it off?"

"The accurate wording is that the output *might not* carry it. That happens when a request gives any one of the three a non-default value. It holds on Claude Opus 4.5, and also on Claude Opus 4.6, Claude Sonnet 4.6, Claude Sonnet 4.5, Claude Haiku 4.5, and Claude Opus 3, which is available by request."

Priya searched the repository. "We never set them."

"Our client library might. Look through its settings, then look at the request body it actually sends. If `temperature`, `top_p`, or `top_k` shows up, remove it."

She had one more concern. "Product will ask whether the watermark makes the answers clumsier."

"Tell them it leaves the meaning, the quality, and the readability of the text as they were."

"And does it label the text with our company?"

"No," Tom said. "It carries nothing about us as developers and nothing about the organization."